**Q: First time trying Claude Managed Agents multiagent sessions. How does the lead agent actually hand work to the others? Do I write a custom tool for that?**

You don't write one. The lead agent, called the coordinator, is given delegation tools automatically once its `multiagent` field declares a roster, the list of agents it can use. Its thread, the context-isolated event stream that it runs in, receives two tools: `list_agents` shows the roster, and `send_to_agent` gives a member a task or sends it a message.

The coordinator decides when to call them, so use its `system` prompt to say what to hand off and to whom. Subagents see none of the coordinator's conversation, so each task has to carry what they need. The feature is beta, under the `managed-agents-2026-04-01` header.